**Keeping Claude's file tools from reading outside the project**

If you want Claude Code's file tools confined so they can't read beyond the session's working directories, even in `bypassPermissions` mode, one settings key provides that across all permission modes. Know its two gaps: Claude Code's own required files remain readable, and an MCP server can still open files wherever it otherwise could, since the key doesn't restrict it. Set `permissions.blockReadsOutsideWorkingDirectories` to `true` to turn the block on.